One model serves a Claude message thread from start to finish, which has a consequence when server-side fallback steps in. Message threads (beta, header `message-threads-2026-08-12`) let the Messages API remember a conversation, but a reply that came from a fallback model is left unstored, so there is nothing to continue from. The way forward is to resend everything in a fresh create request: the earlier turns, that reply, and the next message, still carrying the server-side fallback beta header. This is also how the SDK's thread helper behaves. Such a reply is recognizable by a `fallback_message` entry in `usage.iterations`.